**Can I forward a section of the /pre-meeting prep doc to a client as is?**

Sharing is your decision, but expect a recommendation first. In Claude for Financial Advisors, Anthropic's plugin of advisor workflows for Claude Cowork, the /pre-meeting skill tells Claude that if the prep doc or any excerpt will be shared with the client, it should recommend running those excerpts through /compliance beforehand. A related rule limits what goes into the file in the first place. Since the doc carries client data, it is meant to hold what this particular meeting needs and nothing more.